**Blank rows in an activity feed**

An activity feed that adds a row for each `thinking` block from Claude Sonnet 5.5 can end up with blank rows, even after the developer has chosen a thinking `display` value that returns text, such as `"summarized"`. The fix is to skip the row when there is no text. Progress updates, Claude's notes between tool calls in this Claude API beta, may arrive as empty blocks whatever `display` is set to.